**The session budget as a soft stop for runs**

A session budget in Claude Managed Agents (beta) pauses every open workflow run once it is reached, but it doesn't cut off requests in flight. Each of a run's threads finishes the model request it had already begun. Spending can therefore exceed the budget by as much as one request per working thread, so the budget isn't an exact ceiling for these executions of agent-written programs.